An IT automation bot for a design agency gets "forbidden" when it touches the list of networks allowed to use Claude. The developer has rotated its credential twice with no improvement.

A new credential won't help if the 403 carries one of three codes. Claude Platform's beta IP allowlist Admin API (header `admin-ip-allowlist-2026-10-22`) reports them in `error.details.error_code`.

`ip_not_in_allowed_range` means the allowlist is on and the bot's address is missing from it. The request must come from a listed address, and if the range was only just added, a later retry is the answer. `sandbox_egress_restricted` means the call started in a Claude sandbox whose network access is restricted, so it has to be sent from outside that sandbox. `ip_allowlist_changes_disabled` means Anthropic sets this organization's list. Reading still works, replacing does not, and the agency should contact Anthropic support.